**`stop_reason` and outcome results in Claude Managed Agents**

`stop_reason` on the Claude Managed Agents `session.status_idle` event tells why a session stopped. `end_turn` means done, `requires_action` means an answer is needed, and `budget_reached` means the session hit its budget, which must be raised or removed to resume. Grading against a rubric is reported separately in `span.outcome_evaluation_end`, which carries a `result` and an `explanation`. The possible results are `satisfied`, `needs_revision`, `max_iterations_reached`, `failed` and `interrupted`.